**SemVer in the Anthropic PHP SDK**

SemVer, short for semantic versioning, is the set of conventions that the Anthropic PHP SDK package (`anthropic-ai/sdk`) follows for its releases. The package states one specific rule about what counts as breaking: improvements to its PHPDoc type definitions are considered non-breaking changes. Those definitions are non-runtime, since they are type annotations rather than code that executes when the application calls the Claude API.